The `/mcp` command in Claude Code shows a list in which a user can confirm that Wiley's Scholar Gateway connector (Beta) is available:

```
/mcp
```

Scholar Gateway should appear in the claude.ai section of that list. If it isn't shown, select "Show unused connectors" at the end of the claude.ai section. This check comes after connecting Scholar Gateway in Claude, signing in to Claude Code with the same Claude account, and restarting.